**Is the bucket-and-key decision a one-time setting for our whole EFS platform on Bedrock? I'd like to pick once and forget about it.**

It's made per customer. A platform offering Enterprise Frontier Safeguards (EFS) on Amazon Bedrock, that is, a company serving Claude to its own end customers, decides for each eligible end customer who holds the S3 bucket and KMS key: the platform or that customer.

Think about staffing before you answer, because the holder also takes on reviewing Safety Cases. Say you keep the bucket and key for a customer called Northwind: Northwind's data sits in your bucket and your team reviews its Safety Cases. If another eligible customer, Contoso, holds its own bucket and key, the data goes to Contoso's bucket and Contoso does the reviewing.